A travel agent's nephew wrote a server that looks up flight prices from an online booking service. It touches nothing on the computer; every call goes to the service's cloud API. He is about to package it as a desktop download so the agency staff can install it.

The build-mcpb skill, in the mcp-server-dev plugin of anthropics/claude-plugins-official, tells him to stop. MCPB bundles a local MCP server with its runtime, and the skill advises against using it for a server whose only job is calling a cloud API, describing that case as "a remote server wearing an MCPB costume." The staff gain nothing from running it locally, and he would take on a local-security burden for no reason, since an MCPB server has no sandbox and runs with full user privileges.

A remote HTTP server is almost certainly the better fit, and the plugin's `build-mcp-server` skill covers that path.